**Of the schema combinators, which can Claude structured outputs handle?**

*Short version please: `anyOf`, `allOf`, `oneOf`, `not`.*

Two are supported and two are rejected. `anyOf` and `allOf` work, apart from certain uses that return a 400 error: one example is `anyOf` in the same schema object as `type` or `properties`, and another is `allOf` over schemas that conflict. `oneOf` and `not` both return a 400 error. Where you have `oneOf`, write `anyOf` instead:

```json
{ "anyOf": [{ "type": "integer" }, { "type": "boolean" }] }
```

This applies to JSON outputs and to strict tool use (`strict: true` on tools) alike. Claude 5.5 and earlier models follow some different rules and limits.